A team whose security information and event management (SIEM) system takes in the entire Activity Feed from the Compliance API is already receiving the changes recorded on the claude.ai Security posture page, where Claude settings are compared with Anthropic's recommended controls. Recorded changes are only part of what security tools can read. The present result of those comparisons is readable too. Both the changes and the current results reach security tools through the Compliance API.